Marco, an engineering manager at a games studio, has a Claude Code plugin that was written for general use. His studio has its own tools and its own way of moving work along, and he would rather reshape this plugin than write a replacement.

The skill meant for this is `cowork-plugin-customizer`, one of two skills in the Plugin Management plugin from the Claude marketplace. Its description reads: "Customize a Claude Code plugin for a specific organization's tools and workflows." The listing also names the kinds of request it is intended for, including "customize plugin," "set up plugin," "configure plugin," "tailor plugin" and "adjust plugin settings." With Plugin Management added through the "Add to Claude" link on its marketplace page, a request from Marco to tailor the plugin to his studio's tools and workflows is the sort of task this skill is described as handling.